Positive confirmation that Anthropic approved a customer for Enterprise Frontier Safeguards (EFS) comes from the API, since the Claude Console shows only **Pending** or **Rejected** and gives no indicator for approval. In Python, with `profile_id` set to the ID of the marked user profile, the lookup is:

```python
client = anthropic.Anthropic()

profile = client.user_profiles.retrieve(profile_id)

print(profile.programs)
```

This call corresponds to `GET /v1/user_profiles/{id}`, and the part of the response to read is `programs.efs`, named `Programs.Efs` in C# and Go.